A chart's number reflects where it falls in the finished report, regardless of when it was made. A DCF sensitivity heatmap is therefore saved as `chart_28_dcf_sensitivity_heatmap.png`, and the stock price chart as `chart_01_stock_price_performance.png`. Both follow the pattern below, which Task 4 (Chart Generation) of Anthropic's initiating-coverage skill, in the `anthropics/financial-services` repository, says to use always.

```
chart_[NUMBER]_[DESCRIPTION].png
```